**Does a session on Bedrock have only one thread?**

*I'm new to Managed Agents. I assumed a session and a thread were basically the same thing, one to one. So why does the Bedrock API ask for a separate thread ID?*

They are not the same thing. In the beta Managed Agents interface of the Claude API on Amazon Bedrock, a thread is an execution thread within a session. Every session has one primary thread, and it can also have child threads, anywhere from zero upward. A session with no children has just its primary thread, while another session may hold several.

Since a session can contain more than one thread, the Get Session Thread (Amazon Bedrock) endpoint names the specific one you want: `GET /anthropic/v1/sessions/{session_id}/threads/{thread_id}`.